`serverTools:` configures server-side tools per model in Claude for Foundation Models, the beta Swift package for Apple's Foundation Models framework on the OS 27 betas. The tools are web search, web fetch and code execution, and they run on Anthropic's infrastructure within a single round-trip. They are distinct from the framework's `tools:` array, which holds client-side tools that the framework invokes on the device. With `auth` as the credential:

```swift
let model = ClaudeLanguageModel(
  name: .sonnet5,
  auth: auth,
  serverTools: [
    .webSearch(maxUses: 5),
    .codeExecution,
  ]
)
```